**Briefing: where each part of a math lesson plan comes from**

In anthropics/k12-teacher-skills, the `k12-lesson-plan-creation` skill ties specific parts of a math lesson plan to Learning Commons Knowledge Graph tools. Seven are available for mathematics: `find_standard_statement`, `find_standards_progression_from_standard`, `find_misconceptions_for_standard`, `find_learning_components_from_standard`, `list_standards_for_mathematical_practice`, `find_curriculum_lessons` and `find_materials_for_lesson`. In the calls below, `caseIdentifierUUID` is the identifier extracted from the lesson's standard.

**LEARNING GOAL section.** The call `find_standards_progression_from_standard(caseIdentifierUUID, direction="backward")` supplies the prerequisite. Only the single primary prerequisite standard is extracted, and it is quoted verbatim. The skill describes this as non-negotiable and treats an unnamed prior standard as a critical failure.

**SWBAT ("students will be able to") bullets and the observation template.** Up to 5 sub-skill descriptions come from `find_learning_components_from_standard(caseIdentifierUUID)`. They serve directly as the SWBAT bullets and as the look-for row labels in the observation template, and the rest are discarded.

**Misconceptions.** The 3 most relevant are drawn from `find_misconceptions_for_standard(caseIdentifierUUID, subject="Mathematics")`. Each is reduced to the student behavior and the teacher move, then reworded. An empty result means drafting 3 from training knowledge.

**SMPs (standards for mathematical practice).** The skill has Claude choose 2–3 from training knowledge. No Knowledge Graph call is needed for them, although `list_standards_for_mathematical_practice` appears among the available tools.

All the calls happen before drafting begins. The teacher sees their findings in chat only as the one-line standard read-back in the draft, never as a results summary.